`RUNBOOK.md` is a file included with the `zoom-video-sdk-ios` skill, which covers the Zoom Video SDK for native iOS apps in the partner-built Zoom plugin of Anthropic's `knowledge-work-plugins` GitHub repository. The skill lists the file under its "Operations" heading and describes it as a "5-minute preflight and debugging checklist."